**Does the URL policy go in the `tool_runner` call?** *I have the function written but don't see where to register it.*

It goes to the driver when you construct it. In the beta browser toolset of the Python and TypeScript SDKs, the driver is your subclass of `BetaAbstractBrowserToolset20260801`. Below it's `MyBrowser`, which forwards its options to the base class, and `backend` is the object that controls your browser. `url_policy` and `urlPolicy` are your policy functions, which the SDK calls before `navigate` runs.

```python
from anthropic.tools import ToolError
from anthropic.tools.browser import BetaURLContext

browser = MyBrowser(backend, url_policy=url_policy)
```

```typescript
import { type BetaURLContext, ToolError } from "@anthropic-ai/sdk/helpers/beta/toolsets";

const browser = new MyBrowser(backend, { urlPolicy });
```

Python splits the two imports across `anthropic.tools` and `anthropic.tools.browser`, while TypeScript takes both from one module. The tool runner then receives the driver in `tools`.